Refill reminders for pharmacy chains are drafted by a messaging product built on Claude, and the prompts hold protected health information (PHI). One chain didn't qualify for zero data retention (ZDR), so the routing code would send it through the workspace for ineligible end customers.

That workspace has 30-day retention, so the developer reads the company's Business Associate Agreement (BAA) first. If the BAA covers PHI only when ZDR is used, PHI must not go through any workspace with 30-day retention, including this one.

When the product needs PHI on a model that requires 30-day retention, the route is a separate HIPAA-ready organization. The company asks its Anthropic account team about one and sends no PHI until the team confirms that it's ready. The warning belongs to workspace setup on the Claude API, Claude Platform on AWS, and Claude Models on Google Cloud (Anthropic managed).